Image assets, presentation templates, presentations, shared slides, team slide templates and workspace users each have a matching search tool in one Claude marketplace connector. In that order the tools are `find_image_asset`, `find_presentation_templates`, `find_presentations`, `find_shared_slides`, `find_team_slide_templates` and `find_workspace_users`. They are part of Beautiful.ai MCP, the Beautiful.ai plugin's connector for presentations.